`{ "type": "mcp_toolset", "mcp_server_name": "my-tools" }` is a `tools` entry for a Claude Managed Agents agent (beta, `anthropic-beta: managed-agents-2026-04-01`). It contains no URL. It points to a declared MCP server by name, here the `mcp_servers` entry whose `name` is `my-tools`. These two fragments belong to the same raw HTTP `POST /v1/agents` body:

```json
"mcp_servers": [
  { "type": "url", "name": "my-tools", "url": "https://my-mcp-server.example.com/sse" }
],
"tools": [
  { "type": "mcp_toolset", "mcp_server_name": "my-tools" }
]
```